**Q: Enterprise plan. Can we keep Claude Tag on in Slack Connect channels but block the other company's people from using it?**

Yes. An Owner of your Claude organization goes to **Claude's access > Channels > Slack**, opens the **Advanced** tab, and turns on **Restrict to roles with Claude Tag access**. In channels shared with another company, someone from that company who mentions `@Claude` to start a conversation then gets a message only they can see. In an existing thread, Claude declines their request.

The toggle reaches further than Slack Connect channels. It applies to channels and DMs alike, so members of your own workspace whose role doesn't grant the **Claude Tag in Slack** capability lose access too. Everyone in the shared channel can still read what Claude posts.